A home automation app shows one confirmation card per action: lock the door, dim the lights, set the thermostat. When someone says "get the house ready for bed," Claude sometimes requests several tools in a single response, and the interface, built for one card at a time, silently drops the extras.

Calling several tools at once is known as parallel tool use, and the Claude API lets developers switch it off. On October 3, 2024, Anthropic added the ability to disable it. The developer sets `disable_parallel_tool_use: true` inside the request's `tool_choice` field, which ensures that Claude uses at most one tool. The setting belongs within `tool_choice`, not at the top level of the request. "At most one" includes zero, so the app still has to handle a reply that contains no tool call.